Exposing tools, resources and prompts is the job of a Model Context Protocol (MCP) server, and such a server can be written with any of the ten official MCP SDKs. A Kotlin developer has this ability just as a TypeScript developer does, even though the two SDKs sit in different tiers, MCP's classification of its SDKs (Tier 3 and Tier 1 respectively in the 2026-07-28 MCP documentation).